The Zoom Cobrowse SDK, a JavaScript library for collaborative browsing between a customer and a support agent, supports four browsers according to the zoom-cobrowse-sdk skill in the partner-built Zoom plugin. They are Chrome 80+, Firefox 78+, Safari 14+ and Edge 80+, where the plus sign means that version or later. Internet Explorer is listed as not supported.